Hana supports teams whose repositories use different languages, and she is tired of her Claude Code setup command asking questions that do not apply to the project at hand. The Dynamic Options Based on Context pattern in the interactive-commands reference of the plugin-dev command-development skill (anthropics/claude-plugins-official) looks at the project first. It runs scripts inline with the slash command's !` bash execution syntax, then uses AskUserQuestion, the tool for asking the user to choose, with questions fitted to what was found:

```markdown
---
description: Context-aware questions
allowed-tools: AskUserQuestion, Bash, Read
---

Check existing configuration:
- Current language: !`detect-language.sh`
- Existing frameworks: !`detect-frameworks.sh`
- Available tools: !`check-tools.sh`
```

The three script names are the example command's own illustrations. Once the language is detected, the command asks the questions relevant to it, so the prompts adapt to the project's context.